A lawyer who has just joined a company's legal department inherits dozens of disputes and wants to know where her predecessor's records live. The team uses the Litigation Counsel Plugin, found under `litigation-legal` in Anthropic's anthropics/claude-for-legal GitHub repository, which supports in-house counsel managing a portfolio of matters.

She should open the `matters/` folder, which holds the portfolio in two layers:

```
matters/
├── _log.yaml                  # ledger (all matters, including closed)
├── _README.md                 # this file
└── [matter-slug]/
    ├── matter.md              # narrative intake + theory + posture
    └── history.md             # append-only event log
```

The first layer is `_log.yaml`, the ledger, with one row per matter in a form that skills can parse. The second is one `[slug]/` folder for each matter, where the slug is the matter's short name. Those folders carry the narrative and history that people read and edit. For the full list she reads the ledger; for one dispute's detail she opens its folder.